**We can only bill customers. Are Message Batches available to us?**

*Anthropic has limited our organization to billing customers through Claude Platform linked billing (beta). I'd like to move some bulk work to Message Batches on the Claude API. Any catch?*

There is: an organization with that limit can't use Message Batches. An attempt to create a batch is refused with `403 permission_error`, and the response has no error code. Other organizations handle batches by sending the requests billed to themselves, because a request in a batch can't bill a linked customer. That route is closed to you, as a limited organization can't pay for requests itself. Plan to send the work outside Message Batches, as requests that your customer pays for.